Among its tools, the Zoho CRM MCP server in the Claude marketplace has seven that concern the organization, modules, fields and layouts. Six of their names begin with Get: Get_Organization, Get_Modules, Get_Module, Get_Fields, Get_Layouts and Get_Layout. The seventh is Create_Field. Modules and layouts each appear in both a plural and a singular tool name.